**Dropping workspace management from Terraform without losing the workspace**

An organization owner connects a Slack workspace, a team manages its Claude Tag settings in Terraform for a while, and the team then destroys the resource. The workspace is still there afterward, with the settings it had. That is how `anthropic_beta_claude_tag_slack_workspace` behaves: it governs the settings of a workspace that was set up beforehand. It is part of the Claude Tag beta, which only Claude Enterprise organizations can use.